`CountTokens`, written in full as `aws-external-anthropic:CountTokens`, is the IAM action that Claude Platform on AWS requires for `POST /v1/messages/count_tokens`. It is a different action from `CreateInference`, which authorizes `POST /v1/messages`, so allowing one of them does not allow the other route. Every public API route on the platform requires an action from the `aws-external-anthropic` namespace in this way. AWS CloudTrail records both actions as Data events, its class for high-volume, data-plane operations.